**Question (writing a risk register):** What do I enter under "residual risk"? Our purchasing agent uses async tools on the Claude Messages API (slow calls answered with `status: "running"`, results sent later). Code enforces approvals and a list of permitted payees.

**Answer:** Record it as choice and timing. Tool output can't get past the checks in your code, so an unapproved order or an unlisted payee stays blocked. It can still change which approved step or listed value Claude uses, and when. Injected text might steer Claude toward a different payee on your list, or toward running an approved order at another moment.

Treating tool output as untrusted, labeling where third-party text came from and escaping its angle brackets lower that risk but don't remove it.